**It does nothing, and the conversation shows no error**

Lena, a technical writer, installed a Claude Code mod from a marketplace. It was supposed to add a command, but nothing appeared, and scrolling back through the conversation turns up no warning. She has restarted twice and reread the mod's description.

The place to look is the Claude Code debug log. When a mod's module or one of its hooks fails, Claude Code skips it and the session continues, so a broken mod can look idle. The debug log has a line for every module Claude Code loads or refuses, every hook that fails, and every result it refuses. In an interactive session running a marketplace mod, the line naming the mod goes to this log rather than the transcript. Lena starts the session from her shell with `claude --debug` and searches the log for the mod's name.